**Q: I'm writing a handler for browser actions in the Claude API's beta Messages interface. What does a call from the browser toolset look like?**

Each call arrives as a `tool_use` block. Its `type` is `"tool_use"`, and its `id` is a string matching the pattern `^[a-zA-Z0-9_-]+$`, so it contains only letters, digits, underscores and hyphens. The `name` field gives the action, such as `file_upload`, `find`, `form_input` or `get_page_text`, and `input` is an object holding that action's arguments. The `toolset_name` field is `"browser"`. A `find` call, with a placeholder `id`, has this shape:

```json
{
  "type": "tool_use",
  "id": "example_id-1",
  "name": "find",
  "toolset_name": "browser",
  "input": { "query": "search bar" }
}
```